Encrypting with your own key, arranging for zero retention, and reading activity records each map to a named option on Claude Models on Google Cloud (Anthropic managed). Bringing your own key means customer-managed encryption keys (CMEK), backed by Google Cloud KMS. Zero data retention (ZDR) has to be requested. The Activity Feed is reached through the API, while the Compliance API setting is found in the Claude Console. HIPAA readiness and the beta Safety Cases API complete the set of supported options.